A consultant writing a briefing on AI-driven legacy rebuilds wants to name the exact model behind one vendor's results instead of a product family. For LG CNS, the model is Claude Opus 4.6. Anthropic's case study reports that the Build Center, LG CNS's 200-engineer technology delivery organization, relied on Claude Opus 4.6 for the core work in its Claude Code modernization projects. That work falls into four categories: architecture design, legacy analysis, complex code generation and multi-step workflow execution. The consultant can also state how the pieces fit. Claude Code is the engine of the LG CNS Build Factory service, LG CNS reaches Claude through Amazon Bedrock, and its own orchestration layer sits around Claude Code.